`rivet-javascript`, `websocket-js-sample` and `webhook-sample-node.js` are official Zoom repositories under github.com/zoom. The first is the Rivet library, the second is a WebSocket sample and the third is a webhook sample. The `build-zoom-rest-api-app` skill, in the partner-built Zoom plugin of the anthropics/knowledge-work-plugins repository, lists them in its table of sample repositories alongside Zoom's OAuth samples.